**My current approach is to send `effort: max` to each Claude model and see which ones fail. Surely there's something cleaner?**

The Models API reports this up front, so trial requests are unnecessary. Each effort level has its own entry under `capabilities.effort`, and the one you want is `capabilities.effort.max.supported`. The levels `low`, `medium` and `high` follow the same pattern. In the Python SDK:

```python
m = client.models.retrieve("claude-opus-4-8")
if caps := m.capabilities:
    print(caps.effort.low.supported, caps.effort.medium.supported)
    print(caps.effort.high.supported, caps.effort.max.supported)
```

Keep the outer `if`, because `capabilities` can be `None`. For Claude Opus 4.8, the response marks effort as supported overall and gives `"max": {"supported": true}`.